**Pull request description: hand the bicycle-drivetrain session to Claude Opus 5.6**

**What this changes.** Our design assistant starts each session on Claude Sonnet 5.6, where it gathers requirements. At the modeling step, it now continues the same Claude API conversation on `claude-opus-5-6`. The earlier draft sent that step to Claude Opus 5.5.

**Reason 1: the reasoning survives the handoff.** Thinking blocks are the parts of a response that hold the model's reasoning, and we send them back with the history. Claude Opus 5.6 reads blocks from Claude Sonnet 5.6, Claude Fable 5.2, and Claude Mythos 5.2, none of which Claude Opus 5.5 can read. A conversation that arrives at Claude Opus 5.6 from one of those three models keeps its reasoning. Older sessions that began on Claude Opus 5.5 keep theirs too.

**Reason 2: the toolset fits.** The modeling step uses 48 tools with strict tool use, which holds tool calls to a schema. Claude Opus 5.5 allows 20 strict tools per request. The higher schema complexity limits of Claude Opus 5.6 raise that number to 256, so all 48 go in one request.

**Reason 3: the task matches the model.** Users want a simulation of the chain moving across the gears. Claude Opus 5.6 can write code that builds simulations, 3D scenes, and animated explainers, and it can reason about how physical parts fit and operate together.

**Known limit for reviewers.** The carryover runs one way. Thinking blocks from Claude Opus 5.6 don't carry over to other models, and the API drops them from such requests. If a session goes back to Claude Sonnet 5.6, we still send the full history so that Claude Opus 5.6 can read its own blocks on a later return.